**The cost-held and cost-limit pair**

The cost-held and cost-limit pair is the comparison that leads once a latency lever that costs money, such as fast mode, has been measured on a Claude API workload. One side is the best configuration at no more than today's cost, which shows what the changes give with no money added. The other side is the best configuration within the user's cost limit. Whatever separates the two is what the extra dollars buy.